`meeting.created` is the Zoom WebSocket event triggered when a meeting is scheduled. In the sample payload from the partner-built Zoom plugin's WebSockets event reference, `payload.object` has eight fields: `id`, `uuid`, `host_id`, `topic`, `type`, `start_time`, `duration` and `timezone`. The sample describes a meeting with the topic "Weekly Team Sync".

```json
{
  "event": "meeting.created",
  "payload": {
    "account_id": "abcD3ojkdbjfg",
    "object": {
      "id": 1234567890,
      "uuid": "abcdefgh-1234-5678-abcd-1234567890ab",
      "host_id": "xyz789",
      "topic": "Weekly Team Sync",
      "type": 2,
      "start_time": "2024-01-25T10:00:00Z",
      "duration": 60,
      "timezone": "America/Los_Angeles"
    }
  }
}
```